Suppose a platform engineer plans to run agent sandboxes on Kubernetes with self-hosted Claude Managed Agents and needs to know where access comes from. There are two cases. A member of a Claude Console organization that already has access signs in to the Console and selects that organization. Otherwise, access has to be requested, and the people to contact with that request are the Anthropic account team.